Cowork saves pages on a member's computer, and an organization decides whether its members may use those pages and share them. The control for this is the setting named "Live Artifacts in Cowork". A change to it shows up in the Claude Compliance API: among the results of `GET /v1/compliance/activities`, a `ClaudeOrganizationSettingsUpdated` activity lists the change in `updates` with the `type` value `cowork_live_artifacts_enabled`.